# Decision guide: how should Claude reach this capability?

Start from where the capability lives, then pick the Claude Platform feature that connects to it.

| The capability is… | Use | What happens |
| :-- | :-- | :-- |
| A function in your application | Custom tools | You give a name, description and input schema. Claude requests a call, and your code runs it and returns the result. |
| A tool of yours that must be called many times | Programmatic tool calling | Claude calls your tools from code in the code execution container, instead of one model round trip per call. |
| A tool on a remote MCP server | MCP connector | Claude calls the server's tools, and you run no MCP client of your own. |
| An MCP server inside your private network | MCP tunnels | The connection is outbound-only, with no inbound ports open. |
| A local MCP server, or MCP prompts or resources | Your own MCP client with the client-side MCP helpers | SDK helpers convert between MCP types and Claude API types. |
| A browser or desktop that you supply | Browser and computer use SDK toolsets | Classes in the Python and TypeScript SDKs connect the browser use tool or computer use tool to that environment. |

Two features in this area both involve many calls and differ in mechanism. Parallel tool use means that Claude can request several tools in one response, such as a weather lookup and a calendar lookup together. Programmatic tool calling moves the calling into code, which fits a loop such as looking up 200 order IDs.